**Telling an auditing subagent "don't edit anything" in its prompt feels flimsy. Can Claude Managed Agents take the other tools away instead?**

Yes, through the toolset config. Turn `agent_toolset_20260401` off by default, then switch on only `read`, `glob` and `grep`. That is how a read-only specialist such as a code reviewer is built in Claude Managed Agents (beta). Pass this to `client.beta.agents.create` in the Python SDK:

```python
tools=[{"type": "agent_toolset_20260401",
        "default_config": {"enabled": False, "permission_policy": {"type": "auto"}},
        "configs": [{"name": n, "enabled": True} for n in ("read", "glob", "grep")]}]
```

`"enabled": False` in `default_config` disables the toolset's tools, and each entry in `configs` enables one by name. In a multiagent session every thread takes its tools from its own agent's config, so the reviewer keeps these three while other agents on the team have different sets.